For a hiking trail recommender on `claude-sonnet-5-5`, a tester swaps the system prompt mid-chat to provoke a report of discarded reasoning. Nothing is reported. Her test turns were one-line questions such as "Is the lake loop flat?"

The Claude API's prefix check validates thinking blocks against the content before them, so a session without thinking blocks gives it nothing to check. With adaptive thinking, `claude-sonnet-5-5` can skip thinking on an easy prompt. The test needs prompts that make Claude think, such as "How many positive integers below 500 have exactly 6 positive divisors?", and it should confirm that the first response contains a `thinking` block.

Each request also needs the beta header `thinking-binding-controls-2026-08-01` and `prefix_mismatch_behavior` set to `"drop_block"`. If the `input_transformations` array still lists nothing after the deliberate change, check that the history being sent holds a thinking block.